**"Deleted" on screen, traffic still flowing**

A travel-booking company runs self-hosted Claude Managed Agents on Kubernetes. An engineer deletes a suspect session's sandbox pod, sees `deleted` in the terminal, and notices that network traffic continues. She considers rerunning the command with `--force`.

The message arrives early. `kubectl` prints `deleted` before the pod has stopped, and the old pod can keep running until the command returns. The return of the prompt is what she should wait for:

```bash
kubectl -n cma delete pod "${POD:-${SANDBOX:?}}" --grace-period=1
```

Here `POD` holds the pod's name, with the sandbox's name in `SANDBOX` as the fallback.

Adding `--force` makes matters worse, because it hides the pod and doesn't stop it. She may also see a replacement pod start, which can happen on Kubernetes. Pausing the session's own agent beforehand matters because otherwise a new sandbox can repeat the tool call.